# Questions and answers about the Anthropic SDK for PHP

**What is it for?**
It is the library through which PHP applications access the Claude API.

**How little code does a request to Claude take?**
A minimal program creates a client, sends one message and dumps the response:

```php
<?php

use Anthropic\Client;
use Anthropic\Messages\Model;

$client = new Client(
  apiKey: getenv('ANTHROPIC_API_KEY') ?: 'my-anthropic-api-key'
);

$message = $client->messages->create(
  maxTokens: 1024,
  messages: [['role' => 'user', 'content' => 'Hello, Claude']],
  model: Model::CLAUDE_OPUS_5_6,
);

var_dump($message->content);
```

**Where does Claude's answer appear in that program?**
On the final line. The `create()` call returns a message object, and its `content` property holds the reply.

**Is the SDK under the MIT License or the Apache License?**
The project's license is the Apache License, Version 2.0. It used the MIT License earlier, and some material keeps those terms.

**Which material is still MIT?**
There are two categories. One is any version of the SDK that was released before the license changed. The other is any third-party contribution that was merged before the change.

**Our application still uses a release from before the license change. Did its terms switch to Apache 2.0?**
No. A version of the Anthropic SDK for PHP released before the move away from the MIT License remains under the MIT License.

**Does the Apache License cover a contribution that an outside developer made long ago?**
If that third-party contribution was merged before the license change, it stays under the MIT License even though the project as a whole is now under Apache 2.0.